**Seeing the calendar and the inbox together**

Planning a week by hand usually means opening the calendar, scanning the inbox, perhaps checking a few documents, and then working out mentally which meetings need preparation and what is urgent. Connections between those sources get lost in the context switching. Claude, with the calendar and mail platform connected, handles this task: it goes through both at the same time, picks out how they relate, and produces an organized overview of the items that need attention alongside the hours available for them.